Users waiting on the first words of a streamed Claude reply can see them earlier if the stream doesn't carry thinking text ahead of the answer. On Claude Sonnet 4.6, for example, where thinking blocks default to summary text, a Messages API request removes that text by setting `thinking.display` to `"omitted"`. Expect the same charge as before, since the setting empties the thinking blocks without changing billing.